**Claude Tag API: availability and beta status**

The Claude Tag API lets an organization inspect how Claude is configured in its Slack channels and workspaces, including which settings apply and where Bundles (named sets of access) are attached. It is a beta feature, and its beta header is `experimental-claude-tag-2026-10-21`. Access is limited to Claude Enterprise organizations, so an organization on any other plan cannot use it.